`baseUrl()` on an `HttpRequest` could return `null` in v2 of the Claude API Java SDK, which let you build a request without setting a base URL. In the release for API version `2026-10-21`, the getter returns a `String` as before, and that string is never `null`, because `build()` throws an `IllegalStateException` when the base URL is missing. Requests that the SDK builds for you had a base URL already.

```java
// v2: builds, and request.baseUrl() is null
HttpRequest request = HttpRequest.builder()
    .method(HttpMethod.GET)
    .build();
```